**Signed in to Claude for Government, but no models to pick**

*Q: One user signs in to Claude Desktop fine, yet the model picker is empty. I'm about to rebuild the device profile. Which key controls this?*

A: Leave the profile alone, because the device's configuration is fine. An empty picker means the user has no seat tier, or none of the tier's models is available in Claude for Government. The same cause applies when a **Configuration can't be used** or **Your organization's settings can't be used** banner appears and its **Details** or **Copy report for IT** text says the provider returned no usable models. Ask an organization owner to check the user's seat tier on the Users page and that tier's models on the Seat tiers page.